**Fixing and diagnosing a desktop app that won't launch**

An IT support technician, Greg, is helping a Windows user whose Claude Code terminal session won't open the desktop app. The screen shows `Couldn't open Claude Desktop`, meaning that the system command Claude Code uses to launch the app failed.

The first step is to open Claude Desktop manually, then run `/desktop` in the session or `claude --desktop` in the shell again.

Greg also wants the failed command's full error output. On macOS or Windows, he retries with debug logging on and then checks the debug log. Inside a session, he runs these in order:

```text
/debug
/desktop
```

From the shell, he names a log file in place of `<path>`:

```bash
claude --desktop --debug-file <path>
```